Samuel, a student, ran a Claude notebook twice for the same city and got 62 degrees and rain, then 81 degrees and sun. He suspects he broke something.

The notebook is the Claude Cookbook recipe "Tool search with embeddings" (November 24, 2025), and its weather is fake on purpose. The Python function `mock_tool_execution(tool_name, tool_input)` branches on the tool name and returns a `json.dumps(...)` string of mock data, much of it random. One branch looks like this:

```python
elif tool_name == "get_timezone":
    location = tool_input.get("location", "Unknown")
    return json.dumps(
        {
            "location": location,
            "timezone": "UTC+9",
            "current_time": datetime.now().strftime("%Y-%m-%d %H:%M:%S"),
            "utc_offset": "+09:00",
        }
    )
```

Every location gets UTC+9 there, and the `get_weather` branch picks temperature and conditions at random. The function exists for demonstration only. In a real application, tool executions would call actual APIs or services, so Samuel needs to replace the mock branches with real calls.